Whether each access produced an Access Transparency event, and whether an event's description of the access is accurate, are questions that cryptographic verification on Claude Platform leaves open. A successful check establishes a narrower point: entries have stayed the same since Anthropic committed them. The coverage of Access Transparency and the arrival time of its events are unaffected as well. These are the limits of the transparency log, a beta feature.